**Content attributes on a Managed Agents turn span**

Three OpenTelemetry attributes carry a turn's content in Claude Managed Agents when the content mode is Full content:

- `gen_ai.system_instructions`: the system prompt, found on a thread's first turn span.
- `gen_ai.input.messages`: your messages and tool results, `system.message` events, and messages from other threads.
- `gen_ai.output.messages`: the agent's messages, tool uses, and tool results.

The default mode, Metadata only, leaves prompts and responses out. Destinations of organizations with a HIPAA or FERPA data-handling restriction with Anthropic export only metadata in either mode.